Before answering a custom tool call in Claude Managed Agents (beta), a client has four questions: may it run, which tool is it, what are the arguments, and how is the reply matched to the call? The fields `evaluated_permission`, `name`, `input` and `id` answer them in that order, and all sit on the `agent.custom_tool_use` event. A workflow-following loop proceeds only on `"allow"`, then copies `id` into `custom_tool_use_id` of its `user.custom_tool_result`. In TypeScript, with the developer's own `callTool`:

```typescript
if (event.evaluated_permission !== "allow") break;
const result = await callTool(event.name, event.input);
```